A student building a personal-finance chatbot on Claude has sketched four jobs for it: quote a share price, change dollars into euros, project savings growth and pull headlines. Tomasz is unsure which inputs should be mandatory. The Python tool library in the Claude Cookbook recipe "Tool search with embeddings" defines four finance tools for those same jobs, and each lists its mandatory inputs in the `required` array of its `input_schema`:

- `get_stock_price` requires `ticker` and takes an optional boolean, `include_history`.
- `convert_currency` requires all three of `amount`, `from_currency` and `to_currency`.
- `calculate_compound_interest` requires `principal`, `rate` and `years`, while `frequency` is optional.
- `get_market_news` requires `query` and accepts an optional `limit` on the number of articles.

Tomasz can follow the same pattern: a parameter declared under `properties` but absent from `required` is optional. These four make up half of the recipe's 8-tool demo library, alongside four weather tools.